**`claude rm` printed something about "files that weren't checked against a repository". What is Claude Code telling me?**

It means files remain in the background session's worktree directory, and that directory falls into one of two cases. Either it isn't inside any git repository, or a `WorktreeCreate` hook manages it. That hook is what you configure so that Claude isolates edits under a version control system other than git.

Copy out any files you want to keep before you clear the directory. Once they're safe, you can remove the directory yourself and run the command again:

```bash
claude rm <id>
```

That route works whatever hooks you have. Depending on your hook setup, pressing `Ctrl+X` twice on the session's row in agent view may be an alternative.